`input_tokens`, `output_tokens`, `cache_read_input_tokens`, and `cache_creation` are the token fields in the `usage` object of a Claude Managed Agents (beta) session. The first is narrower than its name suggests, since it includes only uncached input across all of the session's model calls. `cache_read_input_tokens` holds tokens read from the prompt cache, and `cache_creation` holds cache-creation tokens, broken down by cache lifetime. `output_tokens` is the total output over every model call in the session.